Nadia's monitoring tool logs only "403" when a lookup of a Claude spending cap fails. The on-call team at her fintech startup keeps asking for the specific reason, and she has been guessing from the status number alone.

For the Claude API's beta Get Spend Limit endpoint (`GET /v1/organizations/spend_limits/{spend_limit_id}`), the endpoint-specific error code is in the response body, at `error.details.error_code`. The code listed for this endpoint is `spend_limits_admin_api_writes_not_enabled`, which comes with HTTP status 403. Nadia changes her handler to parse the JSON body, follow `error`, then `details`, then `error_code`, and log that value beside the status. She keeps logging the status too, since the endpoint can also return the Claude API's general HTTP errors.